**`render_all.sh` threw an error. What's the fix?**

Look at the input file. When `scripts/render_all.sh` errors, the `k12-lesson-plan-creation` skill in anthropics/k12-teacher-skills tells Claude to fix `lesson.json`, the file that the Word documents are rendered from, and then rerun the script. The skill notes that the cause is almost always malformed JSON. Once the file is corrected, the same command is run again:

```bash
bash scripts/render_all.sh lesson.json "$OUTPUT_DIR"
```